**Sidebar or framed box: the same Claude Code mod element**

A Claude Code user may see a mod's content as a sidebar next to the transcript in one session and inside a frame above the prompt in another. The sidebar form is used only when the terminal is both wide and fullscreen, and every other case gets the framed form. If more than one is open, tabs labeled with their titles tell them apart. Both forms are the same element that a mod (a plugin with hook code) draws in, called a pane.